**A rejected refresh token may be worth keeping**

Deleting a customer's refresh token as soon as it gets `invalid_grant` can throw away a credential that will become usable again. Unlinking the customer at that point is also a mistake in one case. Leave both the stored token and the link alone, pause that customer's refreshes, and have Anthropic support or your account team confirm the cause. Under Linked billing in the Claude Platform OAuth beta, the case in question is a suspended customer organization, whose refresh token resumes working once the suspension is over.